**We're in a regulated environment and have to control what people hook Claude Desktop on 3P up to, but we still want Anthropic able to support us. Do we have to go fully locked down?**

You don't. The Restricted security profile for Claude Desktop on third-party (3P) is meant for this case: regulated environments that need to control what users can connect Claude Desktop to while keeping Anthropic supportability. Under the Standard profile, users can extend the app with their own connectors. Under the Locked down profile, Anthropic receives no telemetry or logs from the app and delivers no updates. Restricted is an example set of configuration keys, so adjust it for your environment and add your cloud's inference-provider keys.